Text media and buffered media reach an app in different shapes when Zoom's RTMSManager handles Realtime Media Streams (RTMS). Transcript lines and chat messages come as `{ text, userName }` on the `'transcript'` and `'chat'` events. Audio and screen share come as `{ buffer, userName }` on the `'audio'` and `'sharescreen'` events. As the RTMS quickstart in the Zoom plugin for Claude shows, an app subscribes to each of them through `RTMSManager.on`:

```javascript
RTMSManager.on('chat', ({ text, userName }) => {
  console.log(`[Chat] ${userName}: ${text}`);
});

RTMSManager.on('sharescreen', ({ buffer, userName }) => {
  console.log(`Screen share from ${userName}`);
});
```